**Q: I have a week of firewall logs from the machine running our self-hosted Claude Managed Agents server. What do I do with them to check its outbound behavior?**

Build the expected set first. The server connects only to a defined list of destination types, among them its inference provider (the service that answers model calls), its database, allowed MCP servers and Git hosts, token endpoints, and optional services that you configured, such as an OpenTelemetry collector. For every type on the list, write down the hosts that your deployment actually uses.

Then search the firewall log, or your egress proxy's log, for any host outside that set. Keep the server's traffic apart from that of workers and the optional egress gateway, since the list covers only the server.